**Q: I have a few scheduled tasks in Claude Desktop that run on my laptop. Is there a way to tell from the task itself whether last night's run actually happened?**

Yes, look at the task's card. Claude Desktop v5.1231.0 (2026-11-10, bundling Claude Code 2.1.321) added run status to scheduled tasks that run on your computer, in both Cowork and Code. With that release, a card could show one of these messages:

- "Last run failed"
- "Last run failed, will try again"
- "Needs input"
- "Didn't run"

The card could also explain why a run that was due hadn't started yet, for example "Waiting for its previous run to finish". The addition applied to tasks that run on your own computer.